Priya supports an engineering team, and one of her developers reports that the plugin sources he had picked in Claude Code are gone. She wants to know whether a few were dropped or the whole list was cleared at once.

The Compliance API activity feed answers this. It logs `claude_code_user_marketplaces_updated` (object `ClaudeCodeUserMarketplacesUpdated`) when a user's Claude Code plugin marketplace selections are updated on Anthropic servers. She filters by that type:

```
GET /v1/compliance/activities?activity_types[]=claude_code_user_marketplaces_updated
```

Three fields describe the change. `deleted_all` is true when a single request removed every marketplace selection the user had. `keys_deleted_count` gives the number of selections removed. `keys_written_count` gives the number that were added or whose source changed. Both counts are optional and can be null. A record with `deleted_all: true` would show Priya that the whole list was removed in one request.